**Q: Where can I still run Claude Sonnet 4.5? I assume Sonnet 4 lives on in the same place?**

They survive on different clouds. Claude Sonnet 4.5 is retired except on Amazon Bedrock (bedrock-runtime). Claude Sonnet 4 is retired except on Claude Models on Google Cloud (Google managed). Don't carry one model's exception over to the other.

On specs the pair match. Each has a context window of 200K tokens, a max output of 64K tokens, and a base price of $3 input and $15 output per MTok, where MTok means a million tokens. If you can move, Claude Sonnet 5.6 is the latest Sonnet model, at $2 and $10 per MTok with a 1M-token context window.